A marketing analyst knows exactly what she wants to learn: how many orders came from each region last month. She can say it in a sentence, but she has never learned the database's query syntax, and she has no wish to change any records while asking.

The `mongodb-natural-language-querying` skill in the MongoDB (Self-Managed MCP) plugin fits her need. It generates read-only MongoDB queries (`find`) or aggregation pipelines from natural language. To shape the result, it uses collection schema context and sample documents, so the query is written against the structure and examples of the collection in question. Because the skill's description specifies read-only queries, it suits her aim of reading data without altering it. The skill is included when she adds the MongoDB (Self-Managed MCP) plugin from the Claude marketplace.